# Code review: moving a script from `query()` to the V2 Session API

**Context.** The author is porting a TypeScript script built on the Claude Agent SDK. It used the V1 pattern `for await (msg of query({prompt}))` and now needs the V2 Session API, the set of `unstable_v2_*` functions.

**Submitted code**

```typescript
const session = unstable_v2_createSession({ model: 'sonnet' });
for await (const msg of session.stream()) { /* ... */ }
```

**Comment 1: nothing is sent.** In V1 the prompt travelled inside the `query({prompt})` call, so the loop alone was enough. The V2 pattern has two steps. First comes `await session.send()` with the text, and after it comes the `for await` loop over `session.stream()`. Please add the missing call.

**Comment 2: change the declaration.** A V2 session closes by itself when its variable is declared with `await using`. Replace `const` so the script gets that automatic closing.

**Suggested version**

```typescript
await using session = unstable_v2_createSession({ model: 'sonnet' });
await session.send('Hello!');
for await (const msg of session.stream()) { /* ... */ }
```

**Comment 3: is a session needed at all?** If this script only ever asks one question and uses the answer, V2 has a shorter route. The one-shot function `unstable_v2_prompt()` hands back the result directly, with no `send()` and `stream()` pair to write:

```typescript
const result = await unstable_v2_prompt('Question?', { model: 'sonnet' });
```

Keep the session version if follow-up turns are planned, since multi-turn conversation is what the Session API is for.